**We're dropping the Claude Code GitHub Action but our team still likes Code Review on pull requests. Should I uninstall the Claude GitHub App as part of the cleanup?**

Keep it installed. The Claude GitHub App is shared among Claude features that integrate with GitHub, so when you remove the Claude Code GitHub Action you should uninstall the app only if nothing else depends on it. Code Review is one such feature, and web auto-fix is another. Deleting the workflows that use `anthropics/claude-code-action` from `.github/workflows/` is what stops the action from running. If you later have no Claude feature using the app, you can uninstall it in your repository or organization settings under GitHub Apps.